**Controlling and ending access to a fundraising account**

A user who links a fundraising account to Claude may want to know how sign-in works, who controls access and who looks after the integration. In one Claude marketplace listing, the answers are OAuth for authentication, control that remains with the user along with the ability to disconnect whenever they choose, and upkeep by the platform's own company. That listing is for the Givebutter app, which Givebutter both builds and maintains.